**A letter to a newly appointed Owner about checking MCP tunnels in Claude Enterprise**

Welcome to the role. If a compromise response ever sends you to check our MCP tunnels, the work is split between you and the engineer who runs the tunnel stack, and three parts involve you.

The engineer prints the fingerprint of the certificate authority (CA) for each install. You come in when the engineer adds other CAs that a proxy might still serve, since one of those cases turns on whether you can find a printed fingerprint under **Certificates** on the tunnel's page. The final comparison is yours: you hold the finished list against **Certificates**, and you check each token.

Be deliberate with revocation. Any install that still uses a revoked CA starts failing requests immediately, and it keeps failing until the CA is replaced or an Owner adds it again. Never add one again if its key could be exposed.

There is one situation in which you revoke no certificate on the tunnel. It arises when there is a recognized reason for an extra CA (such as a lost CA or an unfinished replacement), a running proxy might still serve it, and we have no record of its fingerprint. When all three hold, contact our Anthropic account team, and still check the tokens.

You may also find nothing unknown, yet see that our own CA was revoked. Calls fail until that CA is replaced. Ask first whether a connect token leaked. If one did, have new connect tokens deployed before anything else. After that, ask the engineer to follow the procedure called "If the CA was revoked."